Row 9 of the decision table in the Compliance API's daily Security posture check fits a control whose newest stored activity is `attested`, `changed`, or `renewed` with `accepted_risk`, while the response has `attestation` `null` and `status` `passed`, `matches_profile`, or `exceeds_baseline`. The verdict is Expected, and you store a placeholder, a stand-in record keyed on the control. If that placeholder resolves because the attestation shows as `failed_check_accepted_risk`, the risk is in effect, so flag it for review once.